# Worked example: "review the data room"

Suppose an in-house M&A lawyer using the corporate-legal plugin from Anthropic's claude-for-legal repository types "review the data room". That phrase is one of the listed triggers for the diligence-issue-extraction skill, along with "diligence review", "extract issues from [folder]" and "what's in the VDR". VDR means virtual data room, and the skill pictures one with 2,000 documents of which 30 matter.

**Inventory comes first.** With a Box, Intralinks or Datasite MCP connected, the skill has Claude pull the index and map folders to request list categories. Its sample inventory looks like this:

```markdown
| Request category | VDR folder | Docs | Status |
|---|---|---|---|
| Corporate & Organizational | /01-Corporate | 45 | Reviewed |
| Material Contracts | /02-Contracts | 312 | In progress |
| IP | /03-IP | 89 | Not started |
```

Any request category with nothing in the VDR is listed as a gap needing a follow-up request.

**The corporate folder** is checked for cap table accuracy and outstanding options or warrants, board consents the transaction requires, stockholder agreement restrictions (drags, tags, ROFR), and subsidiary and intercompany arrangements.

**The IP folder** is checked for founder and employee assignments in the ownership chain, copyleft risk from open source in the product, whether key IP is licensed or owned, and pending or threatened IP litigation.

**A doubtful citation turns up.** Suppose a sell-side disclosure cites a statute for a proposition that seems wrong, and its text is in neither the VDR nor a connected research tool. The skill forbids inventing a description. Claude is to tag the point `[statute unretrieved — verify]` and then retrieve and quote the text, ask the lawyer to paste it, or flag it for outside counsel. The skill explains that a deal-team memo citing a fabricated subchapter "is harder to un-believe than a gap."